Turning a Zoom VTT (WebVTT) transcript into timed text segments, called cues, takes three line-by-line rules in the Zoom plugin for Claude. According to its Recording & Transcription guide, the VTT file arrives with the `recording.completed` webhook. After the content is split into lines, each line is tested:

```javascript
if (line.includes('-->')) {
  const [start, end] = line.split(' --> ');
  currentCue = { start, end, text: '' };
} else if (currentCue && line.trim()) {
  currentCue.text += line + ' ';
} else if (currentCue && !line.trim()) {
  cues.push(currentCue);
  currentCue = null;
}
```

An arrow begins a cue with its start and end times, non-empty lines extend its text, and a blank line ends it. This logic lives in the guide's `parseVTT` function.